**Briefing: third-party components named in the anthropics/skills repository**

The GitHub repository anthropics/skills holds Anthropic's implementation of skills for Claude, which are folders of instructions, scripts and resources that Claude loads dynamically for specialized tasks. The repository includes a file named THIRD_PARTY_NOTICES.md. That file gives attribution notices for third-party software that may be contained in portions of the product. It is organized by license: each heading names a license, lists the components under it, and reproduces the license text.

Entries under two of the headings:

| Component | Version | Copyright | License |
|---|---|---|---|
| imageio | 2.37.0 | 2014-2022, imageio developers | BSD 2-Clause License |
| imageio-ffmpeg | 0.6.0 | 2019-2025, imageio | BSD 2-Clause License |
| FFmpeg | 7.0.2 | 2000-2024, the FFmpeg developers | GNU General Public License v3.0 |

The similar names hide a difference in terms. Although imageio-ffmpeg has "ffmpeg" in its name, it is listed with imageio under the BSD 2-Clause License, while FFmpeg itself appears under the GPL. The FFmpeg entry also gives a location for its source code: https://ffmpeg.org/releases/ffmpeg-7.0.2.tar.xz.

The GPL text reproduced after the FFmpeg entry is version 3, dated 29 June 2007, with copyright held by the Free Software Foundation, Inc. It calls itself "a free, copyleft license for software and other kinds of works." The license document has its own rule: everyone may copy and distribute verbatim copies of it, but changing it is not allowed.